# Decision Guide: Listing the Files in an MCP Skill Directory

A host that implements the MCP Skills extension (`io.modelcontextprotocol/skills`) has two sources for a directory's contents: the skill's manifest, which is the full list of file URIs, digests and sizes in its entry, and the optional `resources/directory/read` method.

**The skill has a manifest.** The host MAY answer the directory query from that manifest.

**The skill is dynamic, or the directory belongs to another resource tree.** A dynamic skill has `"resources": "dynamic"` in place of a manifest. Directory reading supports such skills as well as other resource trees.

**The server has not declared `directoryRead: true`.** Clients MUST NOT call `resources/directory/read` in that case. The setting defaults to `false`.

When the call is allowed, it looks like this under protocol revision `2026-07-28` or later, with the required `_meta` left out for brevity:

```json
{
  "jsonrpc": "2.0",
  "id": 4,
  "method": "resources/directory/read",
  "params": {
    "uri": "skill://code-review/references"
  }
}
```

The directory URI has no trailing slash. The result's `resources` array holds items with `uri`, `name` and `mimeType`, and it covers direct children only. A child directory is marked `mimeType: "inode/directory"`, and going deeper takes another request for that child. Long results are paginated with `cursor` and `nextCursor`.

**A live result shows a file that the retained manifest lacks.** Hosts MUST NOT treat the result as extending the manifest, and they MUST NOT expose the newly listed file as part of the skill. Access to it requires an entry refresh and any required user approval.